# Troubleshooting blocked domains in Claude for M365 with Claude accounts

These entries apply to the Claude for M365 Office add-ins in the Anthropic API (1P) configuration, where users sign in with Claude accounts and inference goes to `api.anthropic.com`.

**Sign-in approval fails and says the browser couldn't be verified.** The `claude.ai` sign-in and approval pages open in the user's web browser and run an hCaptcha browser check. A block on `hcaptcha.com` or `*.hcaptcha.com` can produce this failure, so allow both.

**The approval page never finishes loading.** Scripts and stylesheets for those pages come from `assets-proxy.anthropic.com`. While that domain is blocked, the user has no way to approve the sign-in.

**MCP connector tool calls don't go through.** Check `mcp-proxy.anthropic.com`, the proxy for those calls, which is required whenever MCP connectors are in use.

**Work across apps stops, but everything else in the add-in works.** First confirm that `bridge.claudeusercontent.com`, the feature's WebSocket bridge, is allowed. If it is, and your organization has IP allowlisting enabled for Claude, look at the proxy's outbound (egress) address. Anthropic compares the address that each bridge connection arrives from with your Claude IP allowlist, and an unlisted address disables this one feature.

The preferred fix is to send the bridge domain through the same proxy egress as `claude.ai` and `api.anthropic.com`, for instance by putting it in the same Zscaler app segment or Netskope steering policy. When that routing isn't possible, add the egress address that the proxy uses for the bridge domain to the Claude IP allowlist. Do that only if the address is dedicated to your organization, because a shared range would let in the proxy vendor's other customers too.